**Omissions that last until Claude Code exits**

Two capabilities remain switched off for the life of the Claude Code process after a gateway's upstream rejects them. One is scoped by model: every request for that model goes out without the effort setting, which follows a refusal of `output_config.effort` or of its `anthropic-beta` value. The other is scoped by base URL: requests sent there lack the advisor and developers can't use `/advisor`, which follows a refusal of the advisor tool type or of the advisor's `anthropic-beta` value. Only exiting Claude Code ends either state.